**Q: I do the estimating here. Am I right that actuals marked `probable_standard` are still there for me to see, just trusted less when quoting?**

That is right. In the Claude for Manufacturing plugin, `probable_standard` is the value that the `data-consolidate` skill's backflush check gives to `actuals_confidence` when booked hours look like the ERP posting the routing's standard instead of real shop time. Flagged rows stay in the dataset and are shown. The skill prints the figures that set the flag, and it names the flag by its value, `probable_standard`, in the report so that an estimator can find it on the tab. The consequence for quoting is specific: the `quote-build` skill will not rank these rows above a geometry-derived estimate.